**Get Claude Code Managed Settings Configuration**

Get Claude Code Managed Settings Configuration is a Claude API endpoint, called as `GET /v1/organizations/claude_code/managed_settings/configuration`. It returns two things about an organization: its Claude Code managed settings mode, which determines how members receive settings, and its RBAC Group order, which ranks the groups that have settings by precedence. The endpoint belongs to the Claude Code Managed Settings API. That API is in beta, and only Claude Enterprise organizations can use it.